**An unrecognized first byte or event type**

Suppose a parser for Anthropic's beta Access Transparency transparency log encounters an entry whose opening byte matches no schema it knows. The correct response is rejection. An entry with a familiar opening byte is also refused if its `type` is anything other than the two Access Transparency types, `anthropic_access` and `cmek_preserve`. Both rules bind any verifier that reads leaf entries (the raw bytes for each event) directly, such as those in an entry bundle from the Compliance API. The opening byte in question is the version byte.